The `waiting-` name, in Stage 1 (Default Attack Surface Reduction) of the Claude Security plugin's attack-surface-analysis skill, goes on the patch of a reachability gate that changes behavior for some non-default configuration. Claude must pause and ask the user before including such a gate. A gate that refuses any input accepted today falls into this class in three cases: a default install also uses the handler for that input, no option lets the input through again, or the target's own files name an older client that sent it.